# Reply to a Developer: "My Run Went Quiet Halfway Through"

*Question:* My Claude Managed Agents session has a budget. The agent started a dynamic workflow run, I saw `workflow_run.status_running`, then `workflow_run.status_idle`, and then nothing. Did it crash?

*Answer:* No, it was paused. In this beta API the paused state is named `idle`, and `workflow_run.status_idle` is the event that reports it. The payload is the `workflow_run_id` with no explanation attached, so the event alone can't tell you the cause. Reaching the session budget is one cause, which makes it the first thing to check in your case.

Check the units while you are there. The budget amount is in cents, so a `max_list_cost.amount` of `"500"` is $5 and `"25000"` is $250.00. Runs that the budget paused resume when you raise or remove it, and each such resume produces another `workflow_run.status_running`. Seeing that event several times for one run id is therefore normal.

Three further behaviors matter if you are drawing a status indicator:

1. The first `status_running` marks the moment the run starts to execute, and that can come a while after `workflow_run.created`.
2. A run doesn't always open with `status_running`. One that is idle from the start might receive `status_idle` as its first status.
3. Interrupts are less talkative than budgets. A pause after an interrupt might not send `status_idle`, and a resume after an interrupt might not send `status_running`.

Because of the third point, your indicator shows the last state the server reported, which may differ from the run's actual state after an interrupt.